1Password for Claude, a beta for paid Claude plans, has six requirements: a Mac, Claude Desktop, Claude in Chrome, a 1Password account on an individual, family or business plan, the 1Password desktop app, and the 1Password browser extension. Members of a Team or Enterprise plan face one more condition, which is that an Owner must enable the integration for the organization.